**Glossary: six terms you meet when installing MCP tunnels with Helm**

MCP tunnels on Claude Platform are in research preview, and Anthropic's Helm chart installs them on a Kubernetes cluster. These terms come up during an install.

**Programmatic access.** One of the chart's two install modes. A setup component authenticates through Workload Identity Federation and takes care of the credentials for you.

**Manual provisioning.** The other mode, selected with `setup.enabled: false`. It suits teams that would rather not set up Workload Identity Federation, and in exchange they bring the tunnel token and the certificates themselves.

**Pre-install hook Job.** The form in which the setup component runs. Because it is a Helm pre-install hook, `helm install` blocks until the Job completes, and Helm removes the Job on its own after a success. A failure shows up as a hook error, which the troubleshooting topic on setup component authentication failures covers.

**`tunnel.id`.** The value that attaches the release to an existing tunnel. Left empty under programmatic access, it causes the setup component to create a tunnel in the workspace that the federation rule targets. That is the organization's default workspace unless `api.wif.workspaceId` is set.

**`mcp-tunnel` Secret.** The Kubernetes Secret that the setup component creates. It records the ID and domain of the tunnel, and it also holds the tunnel token and TLS private keys, which makes it the sensitive data at rest. Its namespace deserves your organization's standard protections for Secrets. The `api.wif.*` values are only identifiers, so their presence in Helm release-history Secrets is not a risk.

**Inner TLS.** The encryption carried inside the proxy's stream. The proxy listens on plain WebSocket, and TLS runs within that stream using the server certificate, whose SAN (subject alternative name) must include `*.<tunnel-domain>`.